**I assumed the allowlists in our Claude Code managed settings were final. A developer just added their own MCP server and allow rule. How?**

A managed list isn't closed by default. Developers can add entries to lists such as `permissions.allow` and `allowedMcpServers`. Where a list has an `allowManaged*Only` key, deploy it alongside the list: `allowManagedPermissionRulesOnly` for permission rules, and `allowManagedMcpServersOnly` for the MCP allowlist (reading that lock from any admin source requires Claude Code v2.1.273 or later).

Setting `allowManagedPermissionRulesOnly` has a side effect to plan for. It limits which permission rules from user, project and local files apply, so move the deny and ask rules your organization relies on into managed settings too.